**What does the server actually keep when I create a thread? Is it a full snapshot, attachments included?**

It isn't a full snapshot. A message thread (Claude API beta, header `message-threads-2026-08-12`) stores three things: the conversation that the API sends to the model, the `system` and `tools` values from your create request, and a fingerprint of the fixed fields. The API compares later requests against that fingerprint, and a difference returns a 400 `thread_fingerprint_mismatch` error.

Files are the exception to the snapshot idea. The thread holds them by reference, not as copies. A file introduced on the first turn is still needed on the thirtieth, so keep every file the conversation uses available for as long as you use the thread.